**Adobe Customer Journey Analytics plugin for Claude**

Adobe Customer Journey Analytics is listed in the Claude marketplace at claude.com/marketplace/plugins/adobe-cja. The listing says the plugin lets users access their Adobe Customer Journey Analytics data directly in Claude. Its one-line summary reads "Run reports using your metrics, dimensions, and segments", so the reports are built from the user's own components. The page carries an "Add to Claude" link.